**Q: I've been burned by balance sheets that don't balance and by circular references. Does the `creating-financial-models` cookbook skill check for any of that on its own?**

According to the skill's `SKILL.md` in Anthropic's claude-cookbooks repository, its model performs five quality checks automatically, and both of your concerns are among them. The checks are, in order: balance sheet balancing, cash flow reconciliation, circular reference resolution, sensitivity bound checking, and statistical validation of Monte Carlo results. The last two relate to the skill's sensitivity analysis and Monte Carlo simulation capabilities. `creating-financial-models` still states that professional judgment is required to interpret its results.